**My edited prompt produced a knowledge corpus that scores two points above baseline. Ship it?**

Not until you know the floor. When an eval for a Claude app scores an artifact that your prompt generates, the score moves between builds even if the prompt stays identical. Regenerate the baseline corpus two or three times from the unchanged prompt and score each copy the same way. The spread across those no-change rebuilds is the floor that the effect of a single edit must clear. If the rebuilds land farther apart than two points, your gain is no larger than what a fresh build produces by chance. Only a gain above that spread counts as evidence for the edit.